`match ($event->type)` routes each event from a Claude Managed Agents session stream to its handler in PHP (SDK beta namespace). One arm covers `agent.message`, the agent's output; another covers `agent.tool_use`, a tool call; a third covers `session.error`. The closing `default => null` arm absorbs every type the loop has no handler for, so those events pass without action.

```php
foreach ($stream as $event) {
    match ($event->type) {
        'agent.message' => array_walk(
            $event->content,
            static fn($block) => $block->type === 'text' ? print($block->text) : null,
        ),
        'agent.tool_use' => print("\n[Using tool: {$event->name}]\n"),
        'session.error' => printf("\n[Error: %s]", $event->error?->message ?? 'unknown'),
        default => null,
    };
}
```